**Q: I expected deployment runs to sit under `/v1/deployments/{deployment_id}`, but a colleague says they have their own top-level path in the Claude API beta. Is she right?**

She is. Deployment runs are read from `/v1/deployment_runs`, spelled with an underscore, and the path contains no deployment ID. Two `GET` endpoints are available:

```http
GET /v1/deployment_runs                       # List Deployment Runs
GET /v1/deployment_runs/{deployment_run_id}   # Get Deployment Run
```

The first lists runs, and the second fetches one run by its own ID, `{deployment_run_id}`. Starting a run is different: Run Deployment Now is nested under the deployment, at `POST /v1/deployments/{deployment_id}/run`.